**`disable-model-invocation` in Claude Code skills**

`disable-model-invocation: true` is a frontmatter line in a skill's `SKILL.md` file. With it present, Claude doesn't run that skill on its own in Claude Code.

```markdown
---
name: hello
description: Greet the user with a friendly message
disable-model-invocation: true
---
```

A user can still run this skill by its command, which is `/my-first-plugin:hello` when it belongs to the plugin `my-first-plugin`. Delete the line from any skill that Claude should run by itself.